**HTTP 403 on Claude Models on Google Cloud (Anthropic managed)**

HTTP 403 is the error Google Cloud returns when the caller of Claude Models on Google Cloud (Anthropic managed) lacks permission. Two things need checking on the project being called. First, `claude.googleapis.com` must be enabled, so look for its name in the output of this command, run with your project ID:

```bash
gcloud services list --enabled --project=my-project-id
```

Second, the account needs `roles/claude.user` or `roles/claude.admin`. A new grant or a newly enabled service can take a moment to apply, so when both checks pass, wait and retry.